**The organization pin check in the Anthropic Terraform provider**

The organization pin is the `organization_id` value in a Claude API provider block, and the Anthropic Terraform provider tests its credentials against it before any plan or apply. Credentials from a different organization halt the run with this message:

```text
the configured credentials belong to organization 11111111-..., but the
provider is pinned to organization_id = 00000000-...; refusing to plan or
apply. Use credentials for that organization or update organization_id
```

The message names both fixes: change the credentials, or change the pin.